The k12-lesson-differentiation skill, in Anthropic's anthropics/k12-teacher-skills repository, tells Claude to render its Word documents straight into `$OUTPUT_DIR`, the output directory, and to leave everything the script writes in place:

```bash
bash scripts/render_all.sh differentiation.json "$OUTPUT_DIR"
```

The reason given is that later revision turns re-render from the working files (the `.html` files and `differentiation.json`), even though the teacher only sees the Word documents.